# `managedMcpServers`, `allowedPluginMcpServers`, and merged policies

`managedMcpServers` and `allowedPluginMcpServers` change what merging does in Code, the embedded Claude Code interface of Claude Desktop on third-party (3P). Setting `parentSettingsBehavior` to `"merge"` in Claude Code managed settings layers Claude Desktop's policy values under the Claude Code policy. If `managedMcpServers` lists a server, or `allowedPluginMcpServers` is set, that same `"merge"` value also stops Code sessions from loading the MCP servers that users add to Claude Code. Administrators should check which MCP servers load in Code sessions before deploying `"merge"`.